A chief engineer has ten minutes before a design review and skims the ranked options. The top entry is a component that lacks a mandatory certification. Someone scored the missing certificate as a low mark, and the other columns made up the difference.

The decision-memo reference of the trade-study-report skill in Claude for Manufacturing describes this as a common error that fails in a specific, dangerous way. A disqualified option, meaning one that violates a hard requirement, can still win on weighted total once it is folded into the scored ranking, provided it scores well enough on everything else. The reviewer who skims then sees "a winner rather than a design that legally cannot ship." The skill's remedy is to rank only options that meet every hard requirement and to list the disqualified ones apart, each with the requirement it violated.